Before letting his team rely on an automated protocol tool, a clinical operations manager wants to know what happens during its last step and whether it checks its own work. In Anthropic's clinical-trial-protocol skill, found in the healthcare plugin of anthropics/healthcare, that last step is the concatenation subskill, and it runs in five stages. First it verifies prerequisites: Step 4 must be complete and the three section files must exist. Second, it concatenates those files into `waypoints/protocol_complete.md`. Third, it verifies the complete protocol, including all 12 section headers. Fourth, it updates the metadata files so the protocol is marked complete. Fifth, it displays a completion summary with file details and disclaimers. Checks therefore come both before and after the files are joined.